**Q: What does a finished hiring review look like, and does it still hold if the candidate decides to move?**

The output template of the hiring-review skill in Anthropic's employment-legal plugin leads with an overall verdict:

```markdown
## Hiring Review: [Candidate] — [Role] — [Jurisdiction]

**Overall:** [Clear to send | Changes needed | Escalate]
```

Sections follow on jurisdiction, classification, restrictive covenants, jurisdiction-specific requirements, the offer letter, and action items. A move may undo the review. The output carries a jurisdiction-assumption note stating that the review applies the rules of the employee's work jurisdiction, and that it may not apply as written if the work location changes or the role spans jurisdictions. The note explains that covenant enforceability, exemption thresholds, pay-transparency obligations, salary-history limits and required notices vary materially by state and locality.